A person may type something new while a slow job is unfinished and Claude has already ended its turn. On the Claude Messages API, the application need not hold that text back: if the job has no result yet, the text goes out normally and the call keeps its running state. Should a result be available, one `user` message carries both, with the `tool_result` block ahead of the person's text (on Claude Haiku 5.5, separate requests are recommended). This is how async tools handle a user message during the wait for a late result.